Kitchen staff at a restaurant group photograph delivery labels on their phones and upload supplier price lists as PDFs. A purchasing tool puts all of it directly into Claude API requests and asks which supplier is cheapest this week. Input costs keep climbing.

Each kind of file has its own fix. Images get downscaled to what the task needs, which for a label means text that is still legible. For tables and PDFs, the developer uses the Files API plus code execution, so that extracting prices and comparing totals happens in a sandbox instead of with the whole file in context.

The code execution route has a limit. When there is nothing to extract or compute, the sandbox only adds tokens. A supplier's short holiday notice that only needs rewording for the staff is a case for skipping it.